Chidi's supply-chain auditing agent reasons between many database queries, and he wants it never to run short. His workaround is to enter an enormous number as the reasoning allowance, treating it as "unlimited". The Claude API refuses with a 400 `invalid_request_error`:

```text
`thinking.budget_tokens` should not exceed maximum possible tokens in the context window.
```

The agent uses extended thinking (the deprecated fixed-budget setting) with the `interleaved-thinking-2025-05-14` beta, which lets Claude think after tool results on models where interleaving works. With that beta, the model's context window size is the ceiling for `budget_tokens`, and a larger value is rejected. Chidi needs to find the context window size of the model he calls and lower the budget to that size or less. A budget equal to the window size is within the limit.